**I'm new to agents. What do people actually automate with Tasklet, and how long does setup take?**

Anthropic's Tasklet case study lists several customer use cases: intelligent email triage, revenue reconciliation across tools like Stripe and Ramp, multi-source research, deal desk pipelines and competitor monitoring. At the larger end, one customer built an entire multi-agent back-office system for a venture capital firm in under a week. On setup time, users reported having working automations in minutes, compared with the days or weeks that a traditional workflow build would take. The case study says this speed stood out in customer feedback.